**Does automatic compaction on message threads work with the Claude 4.5 models?**

*We have an older support bot on Claude Sonnet 4.5. I'd like its long threads to summarize themselves when they get too big. Is it just a matter of adding the edit?*

Not on that model. Threshold compaction, the beta feature that summarizes older context once input tokens reach a trigger, needs a supporting model when you use it on a message thread. Claude Sonnet 4.5 lacks that support, as do Claude Opus 4.5 and Claude Haiku 4.5. Send the `compact_20260112` edit to any of the three and the API rejects the request with a 400 error. Move the bot to a model that supports the feature, such as `claude-opus-5-6` or `claude-sonnet-4-6`, and send the edit from the thread's create request onward.